**Q: I'm new on this team. The Claude Approvals check on my pull request has "(observe mode)" at the start of its title and isn't a normal pass or fail. Will it block my merge?**

Usually not. When Claude Approvals is in observe mode, its check ends neutral, and GitHub treats a neutral result as passing. The **(observe mode)** prefix on the title is how you recognize this state.

Don't assume it always ends neutral, though. The check can still wait, fail, be withheld, or not appear at all. Examples include a pull request that changes a policy or classifier file, a policy file on the default branch that can't be used, and a pull request aimed at a branch other than the default.